Lucía manages a greenhouse, and her assistant can request a camera snapshot of the tomato rows. She wants Claude to receive the picture itself, not a note that a photo exists.

The camera helper is a Model Context Protocol (MCP) server that returns an `image` block. The MCP client tutorial for TypeScript (TypeScript MCP SDK 2.0.0 or higher) rebuilds that block as an Anthropic Messages API image with a base64 source. It does so only for the four types the Messages API accepts: JPEG, PNG, GIF and WebP.

```typescript
type ImageMediaType = Anthropic.Base64ImageSource["media_type"];
const SUPPORTED_IMAGE_TYPES = new Set<string>([
  "image/jpeg",
  "image/png",
  "image/gif",
  "image/webp",
] satisfies ImageMediaType[]);

if (block.type === "image" && SUPPORTED_IMAGE_TYPES.has(block.mimeType)) {
  content.push({
    type: "image",
    source: {
      type: "base64",
      media_type: block.mimeType as ImageMediaType,
      data: block.data,
    },
  });
}
```

MCP's `mimeType` becomes `media_type`. If Lucía's camera sends any other format, the tutorial's client substitutes a text placeholder for the image.